An administrator changes the model that Claude uses for a Slack workspace, and every channel without a model of its own follows the change. A channel that already sets a model isn't covered. Besides the workspace, a channel also picks up the organization's Slack defaults, which an organization owner sets in claude.ai. Claude Tag calls this behavior inheritance, and it's the default for a channel's settings. One setting departs from the pattern: channel instructions are added to workspace instructions. The Claude Tag API (beta, Claude Enterprise organizations only) makes workspace and channel changes from code.